The error `thread_fingerprint_mismatch` can come back as a 400 when client-side fallback retries a request. Client-side fallback is the beta Claude SDK middleware that sends a refused request on to models the developer has listed. This error has its own remedy. Where other 400 errors on a retry are fixed by changing or removing a field on the fallback entry (one model's item in the list), `thread_fingerprint_mismatch` is handled by following client-side fallback's rules for message threads.